# Questions and Answers on the Enterprise-Search `search` Skill

**What is it?**
The `search` skill belongs to Anthropic's enterprise-search plugin and is defined in enterprise-search/skills/search/SKILL.md in the GitHub repository anthropics/knowledge-work-plugins. It takes one argument, hinted as `"<query>"`, and directs Claude to cover all connected MCP sources (tools linked through MCP settings) in a single query by decomposing the question, running parallel searches and synthesizing the results.

**Does it search by keyword or by meaning?**
For chat and knowledge base sources, the skill calls for both. Exact matches are handled with keyword search. Otherwise Claude is to use semantic search, which matches on meaning: natural-language queries in chat when appropriate, and semantic search in a knowledge base when the question is conceptual.

**What happens when two tools hold the same information?**
The skill has Claude recognize the overlap, and gives the example of a decision discussed in chat and then confirmed by email. Related results are grouped so the user does not see duplicates, and the most authoritative or complete version is preferred.

**Which version counts as more authoritative?**
That depends on the question. For a factual question, official docs rank above a wiki, and a wiki ranks above chat messages. For a "what did we discuss" query, conversations rank above docs.

**Can the same two results be ordered differently?**
On the authority factor, yes. Take an official design doc and a chat thread about the same project. A factual question about the design puts the doc ahead on authority, while a question about what the team discussed puts the thread ahead.